The `slack` object on a Compliance API remote session, returned by `GET /v1/compliance/apps/sessions/remote`, identifies the Slack conversation of a Claude Tag session. It first names the thread, channel or direct message that the session serves now, and is null while that is a thread with no first message yet. Otherwise it names the most recent thread the session served, and failing that the whole channel it was created for. A whole direct message is not named once its session stops serving it.